**Decision guide: when an expansion plan needs outside counsel**

This guide applies the rules of the international-expansion skill in the employment-legal plugin of Anthropic's claude-for-legal repository.

**If the question is about a local rule,** send it to outside counsel. The skill does not advise on specific local employment law and does not state country-specific rules from its own knowledge. Each country is routed through an outside-counsel briefing, which supplies every substantive local-law answer.

**If an existing plan is being adapted for a second country,** re-run the briefing. The jurisdiction assumption notice in the skill's output limits a plan to the single country identified at intake. It explains that employment law, tax rules, employee-representation obligations and data-protection requirements differ materially by country, region, industry and headcount, and that they change frequently.

**If someone proposes to rely on the plan in place of local lawyers,** the skill rules that out. It is not a substitute for engaging outside counsel, and every new country requires local counsel without exception.

**If it is unclear where the project stands,** read the state fields in the expansion tracker file:

```yaml
strategic_commitment: [testing / long-term]
eor_or_entity: [EOR / entity / undecided]
outside_counsel_engaged: [true / false]
pe_risk_flagged: [true / false]
last_updated: [ISO date]
```

`outside_counsel_engaged` shows whether counsel is on board, and `pe_risk_flagged` whether permanent establishment risk has been raised. `eor_or_entity` records employer of record, entity or undecided, while `strategic_commitment` is either testing or long-term. The ISO date in `last_updated` shows how recent these values are.